Round by round, a debate-practice app injects new hidden instructions: argue in favor, then switch sides. With an official OpenAI SDK pointed at Claude, the developer finds that these instructions no longer sit where he placed them.

Claude's OpenAI SDK compatibility layer hoists every `system` and `developer` message, wherever it appears, and concatenates them with a single newline (`\n`) into Claude's top-level `system` field, ahead of all messages. Consider this Python list:

```python
messages=[
    {"role": "system", "content": "Argue in favor."},
    {"role": "user", "content": "Cities should ban cars."},
    {"role": "system", "content": "Now argue against."},
    {"role": "user", "content": "Round two."},
]
```

Claude receives `Argue in favor.\nNow argue against.` as one system string, with both instructions together at the start. Adding system instructions partway through a conversation calls for mid-conversation system messages in the native Claude API.